Teachers and front-desk staff at a dance-school chain both use a Claude assistant that calls an internal class-roster server. The server has no login of its own, since the developer assumed the private connection already checked who was calling. Now teachers should see only their own classes.

The connection is an MCP tunnel on Claude Platform (research preview), and it does authenticate the transport. The recommended hardening is to also require OAuth on every upstream MCP server, meaning each tool server behind the tunnel, configured as the MCP authorization spec describes (https://modelcontextprotocol.io/specification/2025-11-25/basic/authorization).

OAuth helps the dance school in two ways. It provides defense in depth on top of the tunnel's transport authentication. It also allows user-level authorization at the data layer, which is what lets the roster server treat a teacher differently from the front desk.